**Q: Should I aim to hand whole jobs over to Claude, or keep doing everything important myself?**

Neither extreme matches how generative AI works best. The strongest applications pair human strengths with AI strengths. You bring judgment, creativity, and oversight. An AI assistant such as Claude brings speed and scale.

Take onboarding material as an example. Claude can quickly produce an explanation of your service for a new employee, along with versions for a customer and a potential business partner. You then decide whether each version suits its audience, add your own ideas, and check the facts. The AI's speed gets you several drafts quickly, and your oversight catches problems such as an invented source or outdated information before anyone acts on it.